**The `thinking` field of a `fallbacks` entry**

In the beta Messages API, `fallbacks` is an opt-in list of substitute models that the server tries when the requested model declines for policy reasons. Each entry can carry its own `thinking` field, which configures thinking for that fallback attempt. It accepts the same four types as the request-level parameter (`enabled`, `disabled`, `between_tools`, `adaptive`) or `null`. Its rules apply with the `server-side-fallback-2026-07-01` beta header. Some models don't support fallbacks, and on those a list of fallback models returns a 400 error.

```json
"fallbacks": [
  {"model": "<fallback-model>", "thinking": {"type": "adaptive"}}
]
```